A script that extracts the embedded data from a hillclimb `report.html` on Claude Platform may find short placeholders where transcript text was expected. Each has the form `"\u0001S:<key>"` and stands for a string stored elsewhere in the embed. In the report itself, `hc-adapt.js` resolves these placeholders at load. The strings live in a `{ [key]: string }` map that is never written to `state.json`, and that map is named `strtab`.